A ferry operator's timetable agent, running on `claude-opus-5-6`, crashes deep inside the keyboard library when asked for a key that the remote desktop can't send. The developer had assumed that inputs arrive already vetted.

In the beta computer toolset of the Claude Python and TypeScript SDKs, validation belongs to the driver. Don't count on the SDK to check a call's input, and note that it sets no limit on `duration`, `repeat`, or `scroll_amount`. The driver inspects the fields it uses and raises `ToolError` (throws it in TypeScript) for a call it can't run:

```typescript
import { ToolError } from "@anthropic-ai/sdk/helpers/beta/toolsets";

// inside the driver class; canPress is your own check
protected override async key(
  ctx: BetaToolsetCallContext,
  input: BetaComputerKeyInput
): Promise<void> {
  if (!canPress(input.text)) {
    throw new ToolError(`Cannot press ${input.text}`);
  }
  await this.display.press(input.text, input.repeat ?? 1);
}
```

The model reads the message and can send a corrected call.